Losing the first Docker Compose host of a Claude Enterprise MCP tunnel, while added hosts still use its certificate, means one added host must take over. It receives everything in `data/` apart from `connect-token`, with owner and mode unchanged, then the daily renewal, and finally both of its containers are created again. Transfer copies get deleted, but your `data/` backup is kept. Don't erase the departing host's `data/` until you have seen the certificate authority (CA) on its successor. This step, moving the CA, is skipped in every other removal.